**Does the default model override a member's earlier choice?**

Members may have selected their own model or effort level in the past, and an organization's default can take precedence for new conversations. The Compliance API reports this in the `default_model` setting of GET `/v1/compliance/organizations/{organization_id}/settings`. Overriding an earlier model choice is shown by `enforced`. Overriding an earlier effort choice, for new conversations on the default model, is shown by `effort_level_enforced`, which concerns the `effort_level` field. Even with an enforced default, the product in use and other settings can still affect a member's starting model and effort level.